The founder of a tutoring startup isn't sure yet whether a Claude model suits his lesson-planning product. He has an API account, and he doesn't want to build an integration only to find out that the idea fails.

Playground in the Claude Console lets him try a model or an API feature before he writes any code. It is the tool formerly named Workbench. He opens Playground, runs a lesson-planning request against the model he is considering, and reads the API response. If he wants to test a feature as well, Playground has templates for features like code execution and web search, and it supports every Messages API parameter. The programming can wait until he has seen results from these runs.